**`spinnerTipsOverride` additions in Claude Code 2.1.247**

`spinnerTipsOverride` is a Claude Code setting for spinner tips, and version 2.1.247 extended it in three ways. It gained `tipsFile`, `label`, and entries with this shape:

```
{id, text, cooldownSessions, priority}
```

The purpose of the additions is to let organizations rotate tips of their own alongside the tips that are built into Claude Code.